**Q: My error handler watches for 429 and 529 so I know when the backup model is busy. It never fires with server-side fallback on. Am I catching the wrong thing?**

You are. In the Claude API's server-side fallback beta, where the API retries a refused request on another model, the fallback model's 429 or 529 error never reaches you. The response is the previous model's refusal instead. To detect the situation, look at `stop_details.recommended_model` on that refusal: it names the fallback model when that model was rate limited or overloaded.

Not every error is hidden, though. If a server error occurs once the fallback model's attempt is already under way, it is returned to you just as it would be on a direct request, so your ordinary server-error handling still applies.